The `updated_at_gte` filter on the Admin API's Claude Academy enrollments endpoint, which Claude Enterprise organizations use to read what changed since their last run, has gaps. It doesn't report an enrollment that leaves the list, as happens when a member leaves the organization or deletes their Claude Academy data. It also might not return an enrollment when its member rejoins the organization, when an email address changes, or when a course title changes.